**@-mention improvements in Claude Code, August 2025**

@-mentions in Claude Code were extended by three releases in August 2025. Version 1.0.70 (August 7) supported them in slash command arguments. Version 1.0.83 (August 18) supported files with spaces in their path. Version 1.0.84 (also August 18) added `~/.claude/*` files to the suggestions, which made agents, output styles and slash commands easier to edit.